**How does the privacy-legal plugin know when something should go to my boss instead of staying with me?**

You tell it during setup. The cold-start interview in the privacy-legal plugin (Anthropic's claude-for-legal repository) asks how many privacy people the team has and whether there is a DPO (data protection officer), in-house or outside. It then asks who receives escalations, giving examples: a DPA position above your approval threshold, a DSAR (data subject access request) with legal exemptions in play, a novel processing activity that doesn't fit the PIA (privacy impact assessment) template, or a regulator inquiry.

You name a person or role, such as the GC, the CPO or your boss, or you say "I decide myself." That answer is how the plugin knows when to say "you can handle this" and when to say "loop in" someone.